Six phrases are listed as triggers for the Zoom Contact Center iOS guidance in the partner-built Zoom plugin of `anthropics/knowledge-work-plugins`: "contact center ios", "zcc ios", "zoomccinterface ios", "handleRejoinVideoOpenURL", "zoomccservicedelegate" and "scheduled callback ios". They appear under the `triggers` field of a skill that also carries the setting `user-invocable: false`, meaning it is not marked as one that users invoke. The skill holding both fields is `contact-center/ios`.